# The life of one prompt under Inference hooks

This timeline follows a single message in a Claude Enterprise organization that has connected Inference hooks to its AI security server, the HTTPS service that approves or rejects governed prompts.

**Submission.** A user types a prompt on a governed surface and sends it. The model has not started yet.

**Delivery.** Anthropic makes an HTTPS `POST` to the endpoint that the organization configured. The conversation transcript travels in the request body.

**Verification.** If the organization has generated its signing secret, the request is signed according to the Standard Webhooks specification, and the server can confirm that Anthropic sent it. Signing applies only after that secret has been generated.

**Evaluation.** The server examines the content against the clock. Its answer is due within the verdict timeout, a value the organization configures and which is 5 seconds unless changed.

**Branch one: allow.** The verdict is a small JSON object. This one lets inference go ahead as usual:

```json
{"action": "allow"}
```

**Branch two: deny.** The request is rejected and the model never receives it. Two things follow:

1. The user gets a blocked-by-policy message. It opens with the text that the server placed in the verdict's `deny_reason` field for this request. After that comes the standing message set by administrators, such as a contact or a place to ask for an exception. Where administrators have set none, a built-in default tells the user to contact them.
2. The denial is written to the organization's Activity Feed.